A librarian at a small-town branch has used software for years that sorts returned books into categories and flags overdue accounts. A volunteer now suggests a tool that could draft the monthly newsletter, and she wonders whether it is the same kind of thing as her sorting software.

The two belong to different categories. Generative AI is artificial intelligence that creates new content, and that ability sets it apart from other types of AI that only analyze what already exists. Sorting books works on material that is already there, while a newsletter draft is something new.

To get the distinction straight, she can take the "Generative AI fundamentals" lesson in Claude Academy's AI Fluency Framework Foundations course. One of its stated goals is to define generative AI and explain how it differs from other AI types.